A bookkeeper's assistant built on the Claude API always fetches the client record first, pages through transactions ten at a time, then adds them up. The developer counts a dozen calls for one question.

Four levers leave fewer calls to wait through:

- Prefetch the lookup every task starts with, here the client record.
- Return bigger pages for long results such as the transaction list.
- Use programmatic tool calling when a run of calls ends in a sum, a filter or a count, as the total does.
- Use subagents on a smaller model for independent lookups, such as unrelated vendor checks.

Prefetch has a side effect: in the Claude Cookbook's latency eval (November 2, 2026) on 5.5 models, it made the first call think and delayed the first token. It suits products judged on the whole task better than those judged on the first word.